"Building Products on Claude Opus 4.7" is an on-demand Anthropic webinar in which Solve Intelligence and Blitzy share lessons learned from building on Claude. The two teams discuss what makes the model capable for their use cases, what surprised them, what didn't work at first, and the design decisions that made the biggest difference. Anthropic labels this topic "Honest lessons learned."